Before a calibration group discusses a team's ratings, the manager can lay out each employee's role, level, tenure, proposed rating and notes in a Team Overview, and record team changes, org shifts and project impacts under Manager Notes. Between those two sit Rating Distribution, Calibration Discussion Points, Promotion Candidates and Compensation Actions, for six sections in all. That layout is the calibration prep template of `performance-review`, a skill in the human-resources plugin in Anthropic's anthropics/knowledge-work-plugins repository.